A lab manager at a university spin-off plans to start a small Slack conversation with two technicians and Claude to draft an equipment maintenance checklist. Before she does, she has a question about cost: since she is the one who will start the conversation and make the requests, does the work count against her own seat?

It does not. Work that Claude Tag does in a Slack group DM, a direct message among several people, bills to the user's organization and not to the user's individual seat. Anthropic's Claude changelog put it this way on October 2, 2026: "The work bills to your organization, not your seat."

The manager can therefore add Claude as one of the people when she creates the group DM and mention @Claude with the checklist request, and the company is billed. Claude Tag was in beta on Team and Enterprise plans at that date.